The legal-response skill in Anthropic's legal plugin lists seven escalation triggers for data subject requests, which are requests such as access, deletion or correction of data. A template is not used when the request:

- involves a minor's data, or is from or on behalf of a minor
- comes from a regulatory authority, not an individual
- involves data subject to a litigation hold
- comes from a current or former employee with an active dispute or HR matter
- is unusually broad or appears to be a fishing expedition
- involves data processed in a jurisdiction with unique requirements
- involves special category data (health, biometric, genetic)